A job board reads uploaded résumés through a fake function that executes nothing. It exists only so that Claude Fable 5, forced to call it, returns tidy JSON. A second, real function saves a candidate profile. Claude Fable 5.2 rejects forced `tool_choice` with a 400 error, so both need a new approach.

For the fake function, JSON outputs fit better, since schema-valid JSON was the sole reason for forcing it. For the real one, the developer leaves `tool_choice` at `auto`, names the tool in the instruction ("save this candidate with `save_profile`"), and sets `strict: true` on the tool, which makes the call match its schema.

One exception applies. In an organization with customer-managed encryption keys, Claude Fable 5.2 offers neither strict tool use nor JSON outputs. There the code keeps `auto` and the instruction, omits `strict`, and validates the tool input itself.